**Q: I've written a validation shell script for my Claude Code plugin, but I have no idea what the hook JSON should look like. Is there a sample?**

The plugin-structure skill in Anthropic's plugin-dev plugin gives this one:

```json
{
  "PreToolUse": [{
    "matcher": "Write|Edit",
    "hooks": [{
      "type": "command",
      "command": "bash ${CLAUDE_PLUGIN_ROOT}/hooks/scripts/validate.sh",
      "timeout": 30
    }]
  }]
}
```

An event name, here `PreToolUse`, maps to an array of entries. Each entry has a `matcher` and a `hooks` list. The single hook shown has a `type` of `"command"`, the `command` to run and a `timeout` of 30. `${CLAUDE_PLUGIN_ROOT}` is the environment variable used for paths inside the plugin. In the skill's example layout, hook scripts such as `validate.sh` and `check-style.sh` sit in `hooks/scripts/`, beside `hooks/hooks.json`.